**Adding custom logic to a rule from code**

After spotting an empty slot for an expression in an API response, a coffee roaster's engineer hopes to fill it with extra logic for one of Claude's web access rules.

That slot is `match.condition` on a domain entry, a Claude Tag Bundle's allow or block rule. It holds an extra condition in Common Expression Language (CEL) and is `null` when there is none. The Claude Tag API (beta, Claude Enterprise organizations only) can't set it, and an entry that has a condition is read-only.

The field also matters when an editable entry is read and sent back as an update. The body must hold only `match` and `action`, with `match.condition` left out. In Python, where `entry` is the parsed JSON response:

```python
match = {k: v for k, v in entry["match"].items() if k != "condition"}
body = {"match": match, "action": entry["action"]}
```